A newsroom's infrastructure engineer is connecting the photo archive to Claude and is filling in a verification script. He needs the exact location of everything that the deployment pulls from Anthropic.

The MCP tunnel release for Claude Enterprise consists of three published artifacts, a Helm chart and two container images:

```text
us-docker.pkg.dev/anthropic-public-registry/charts/tunnel@<chart-digest>
us-docker.pkg.dev/anthropic-public-registry/images/tunnel-gateway@<gateway-digest>
us-docker.pkg.dev/anthropic-public-registry/images/tunnel-client@<client-digest>
```

The chart sits under `charts/`, and both images sit under `images/`. The `tunnel-gateway` image runs the setup component and `mcp-proxy`, the stack's own proxy.

Each reference is addressed by digest. The engineer replaces the placeholders with values from the MCP tunnel releases page, each starting with `sha256:`, because older signed releases in the registry would also pass a signature check. The same image references serve as the base when he builds copies that trust a forward proxy's certificate authority.